**A coworker insists Claude only reads JPEGs. Our charts are PNG. Who's right?**

Your PNG charts are supported. Claude reads both text and images in Messages API requests, and four image media types work:

* JPEG: `image/jpeg`
* PNG: `image/png`
* GIF: `image/gif`
* WebP: `image/webp`

You also have two ways to deliver the picture, chosen by the `type` in the image block's `source`. A `base64` source carries the encoded image inside the request, and for one of your charts its `media_type` would be `image/png`. A `url` source points to the image by its address. Either way, the image goes in an `image` block within the `user` message's `content` array.